While configuring the beta Enterprise Frontier Safeguards on Claude Models on Google Cloud (Anthropic managed), an admin might change a workspace's key, its storage, or its Anthropic Human Review setting. The admin might also edit a storage destination or the policy that applies to new workspaces. All of these edits are made on the Data retention page in the Claude Console, and none of them is recorded in Cloud Audit Logs.